# Troubleshooting: the Evaluator-Optimizer Loop Never Returns

**Applies to:** the Python evaluator-optimizer recipe in the Claude Cookbook (December 2024), in which a generator LLM call writes a solution and an evaluator LLM call grades it.

**Symptom:** `loop(task, evaluator_prompt, generator_prompt)` keeps printing generations and evaluations without finishing.

**Cause:** The recipe has a single exit and no maximum number of iterations.

```python
while True:
    evaluation, feedback = evaluate(evaluator_prompt, result, task)
    if evaluation == "PASS":
        return result, chain_of_thought
```

**Check 1: Read the printed status.** The example format offers three verdicts in `<evaluation>PASS, NEEDS_IMPROVEMENT, or FAIL</evaluation>`, followed by a `<feedback>` tag saying what needs improvement and why. FAIL does not stop the loop. It triggers a new generation, exactly as NEEDS_IMPROVEMENT does.

**Check 2: Look at the pass rule.** The example evaluator prompt grades code correctness, time complexity, and style and best practices. It permits "PASS" only when all criteria are met and the evaluator has no further suggestions. Under that rule, correct code with one remaining style suggestion does not qualify. The prompt also restricts the model to evaluating, not solving the task.

**Check 3: Confirm the tags and the value.** `evaluate` sends the original task together with the candidate answer, then reads two tags with the `extract_xml` helper:

```python
full_prompt = f"{prompt}\nOriginal task: {task}\nContent to evaluate: {content}"
response = llm_call(full_prompt)
evaluation = extract_xml(response, "evaluation")
feedback = extract_xml(response, "feedback")
```

It returns `(evaluation, feedback)`. If you edited the evaluator prompt, make sure that it still asks for those two tags and that its success value is the exact string `PASS`, since the comparison is an equality test.

**Fix:** Adjust the criteria or pass rule to match what you need, and add your own iteration cap if the run must end without a PASS.